"We validate with Zod, so broken input can't get through," says the developer of a knitting-pattern shop where Claude uploads instructions through a tool. Then a pattern goes live that ends mid-row.

Schema validation in the TypeScript SDK's beta tool runner catches missing or mistyped fields, but input that was cut off can still satisfy the schema. The signal to rely on is the turn's `stop_reason`. When a streamed turn contains a `tool_use` block, let the runner execute it only if the reason is `tool_use` or `pause_turn`. For anything else, exit the loop first:

```typescript
class TruncatedToolInput extends Error {}

for await (const messageStream of runner) {
  const message = await messageStream.finalMessage();
  const hasToolUse = message.content.some((b) => b.type === "tool_use");
  if (message.stop_reason === "refusal") break;
  if (hasToolUse && message.stop_reason === "end_turn") break;
  if (hasToolUse && message.stop_reason !== "tool_use" && message.stop_reason !== "pause_turn") {
    throw new TruncatedToolInput(`tool input cut off by ${message.stop_reason}`);
  }
}
```